# How to switch devices in the middle of a Claude Cowork task

Claude Cowork sessions that run in the cloud are saved to your Claude account, not to one device. Because a session follows the account, you can change surfaces partway through the work. On Pro, Max and Ultra plans, new sessions run in the cloud on every surface; tasks started on your computer before October 6, 2026 stay on that computer.

1. **Start anywhere.** On desktop, web or mobile, select "Cowork" in the bottom left corner of the message box and describe the task. In the new Claude experience, which merges chat and Cowork, there is no option to select, so just describe the task. The Claude in Chrome side panel opens a Cowork session by itself.
2. **Watch your phone.** A notification arrives there when Claude needs your input or has completed the task.
3. **Open the same session elsewhere.** From the second surface you can see how far Claude has got, reply to its questions, or point the work in a new direction.
4. **Collect the result** on whichever surface you are using when it is done.

**If the task uses a browser,** keep one thing running. A session you launched on desktop can be steered from web or mobile while the Claude Desktop app stays open, so don't quit the app when you leave your desk.

Cowork on web and mobile covers Pro, Max, Ultra and Team plans (in beta on Team), and Enterprise plans once an owner has enabled it.